Which deployment fired, which agent it used, what triggered it and whether a session resulted can all be read from one record in the Claude API's Managed Agents beta. `deployment_id`, `agent` and `trigger_context` answer the first three questions, while `session_id` and `error` show success or failure. The record also has its own `id`, a `created_at` timestamp and `"type": "deployment_run"`. Every item in the `data` array from List Deployment Runs (`GET /v1/deployment_runs`) has these eight fields.